# Decision Guide: A Reviewer's Question Does Not Fit Your Project

This guide follows the Optimization Function Selection reference of the scientific-problem-selection skill in Anthropic's bio-research plugin. The reference treats basic science (how much was learned × how general the subject is) and technology development (how widely used × how critical) as separate evaluation frameworks.

**Step 1: Identify the kind of mismatch.** Phase 6 names four common ones: basic science judged by technology metrics, technology judged by basic science metrics, within-category confusion over whether both axes are required, and a time horizon mismatch. The first two can be recognized from the wording of the reviewer's question.

**Step 2: If your work is fundamental biology and you hear "How widely will this be used?"** The reviewer is holding basic science to a technology standard. State outright that the project is basic science. Open with the claim that it updates understanding of a fundamental process, and that the process is conserved across many systems.

**Step 3: If you are building a tool and you hear "How much did we learn about biology?"** Here the error runs the other way, with a basic science standard applied to technology. Present the project explicitly as technology development. Begin by saying that it enables experiments that are currently impossible, and name how many labs need them and for which applications.

**Step 4: Check your own alignment.** Phase 7 of the reference says that questions about a scientist's values have no wrong answers, while alignment does matter. Three checks follow from it:

- Does the project match your value system?
- Does the evaluation framework match the project type?
- Does your communication lead with the framework?

Both remedies above apply the third check, since each puts the framework first.